**Reclassification precedes the change**

Reclassification means deciding afresh whether a Claude offering is promptable (open-ended instructions and output) or non-promptable (one side or both reliably limited). It has to happen before, not after, any of these product changes:

* Adding a chat box, a custom instructions field, or an API
* Showing Claude's output where only your own data used to appear
* Letting people edit or extend a result by prompting
* Accepting a new kind of content, such as links or file uploads